# Claude Tag pairing codes: single use, 15 minutes

A Claude Tag pairing code, also called a claim code in console errors, is what Claude posts in Slack in reply to `@Claude connect` so the workspace can be paired with a Claude organization on the setup page. Each code works once and expires 15 minutes after Claude posts it. The console reports the claim code as invalid, expired, or already used if it was redeemed already, timed out, or came from a different workspace.